**`session.error` vs `session.status_rescheduled` in Claude Managed Agents: same thing?**

They are different events with different messages. `session.error` tells you that an error occurred during processing. `session.status_rescheduled` is a status change: a retryable error happened, and the session is now (re)scheduling, ready for the orchestration system to pick it up.

In practice, log `session.error` as the error report and read `session.status_rescheduled` as "queued to be picked up again after something retryable". The event that signals active work is a third one, `session.status_running`, which means the session has started running and the agent is actively working. For the end of a session, watch `session.status_terminated`, which arrives on completion or on error.